Whenever a thread heats up on the Model Context Protocol (MCP) Discord, a developer advocate named Sam calms it down informally, with no tools or authority. The fitting role is Community Moderator, which focuses on moderation and Code of Conduct enforcement rather than technical contribution. SEP-2148, the MCP Contributor Ladder (created 2026-01-15, status Final), provides the nomination checklist:

```
**Nominee:** [GitHub handle]
**Sponsor:** [GitHub handle, must be Core Maintainer or Lead Maintainer]

**Requirements:**
- [ ] Member status
- [ ] Links to demonstrated good judgment and composure in community interactions
- [ ] Confirmed understanding of the MCP Code of Conduct and community guidelines

**Sponsor Attestation:**
- [ ] Sponsor confirms nominee can handle sensitive situations with discretion and fairness
```

Sam must already hold Member status, and links to those defused threads can serve as evidence of composure. The sponsor has to be a Core Maintainer or Lead Maintainer, who attests to Sam's discretion and fairness.